**Decision guide: does this town get its own page?**

A location page is a web page devoted to one town that a business serves. The seo-ai-visibility skill in Anthropic's small-business plugin sets a firm standard for these in its content rewrite guide: "Real local pages, or none."

**First question: is there something true and specific to say about this place?** The guide lists the kinds of material that earn a page its existence:

- the buildings the business serves there
- the response time from the shop
- a local job
- a permit or code particular to the town

If the business has material like this, a location page is justified.

**If there is nothing specific to say,** the town belongs on the main service-area page as a listed place. The guide calls that a better outcome than a thin page.

**If the plan is one template copied across many towns,** the guide advises against it. Ten pages that differ only in the town name are duplicate content. Search engines discount them, and AI assistants learn nothing from them.

**If the page looks too short,** adding words is not the fix. The guide sets no target word count and says to write until the question is answered and then stop. In its view, thin pages fail because they answer nothing, and shortness is not the cause. Stretching a 200-word page to 1,200 words with filler leaves it worse for readers and worse for machines. A brief page that carries real local detail therefore meets the guide's test.